**Host paths and container paths for the MCP tunnel proxy**

A certificate stored at `./data/tls.crt` on the host is seen by the proxy container as `/data/tls.crt`, because of these read-only mounts in the Docker Compose stack for MCP tunnels on Claude Platform (research preview):

```yaml
volumes:
  - ./config/mcp-proxy.yaml:/etc/mcp-gateway/config.yaml:ro
  - ./data:/data:ro
```

The `tls:` block therefore uses `cert_file: /data/tls.crt` and `key_file: /data/tls.key`. Beside it sit `listen_addr: ":8080"`, `log_level: info`, `tunnel_domain: ${TUNNEL_DOMAIN}` and `routes:`, plus `shutdown_timeout: 30s` in the programmatic-access example. All of these go into the file written with `cat > config/mcp-proxy.yaml <<EOF`.